**If `claude agents` gets stopped along with its background service, do my running sessions carry on indefinitely?**

Under the change made in Claude Code 2.1.295 (October 8, 2026), they don't. When `claude agents` is stopped with its background service, running sessions stop in about a minute unless you run `claude agents` again, and a notice tells you this is going to happen. The change applies on macOS, and on Linux machines where the service isn't installed. To keep the sessions alive in that situation, run the command again within that roughly one-minute window:

```
claude agents
```